Archiving a memory store in Claude Managed Agents cannot be reversed, since no unarchive operation exists. After it, the store cannot be attached to new sessions, the store's own fields cannot be updated, and none of its memories (the text files inside) can be created or updated. Sessions that already had the store attached keep the attachment, though the store rejects new memory writes. Memory stores are in public beta.